A touring cellist always travels by train, so airfare is of no use to her. She needs rooms in several cities and asks whether a Claude plugin known for flight alerts does anything for lodging.

SlickTrip does. The tool list on its Claude marketplace page has six hotel tools:

- `search_hotels`
- `track_hotel`
- `hotel_details`
- `hotel_price_calendar`
- `hotel_booking_options`
- `add_hotel_bucket_list`

According to that page, SlickTrip searches hotels with live prices and can set an alert on a hotel stay, emailing or texting when the price drops. A bucket list is an alert for a route or a place with flexible dates and a price the traveler is willing to pay. When the cellist is ready to book, SlickTrip lists the sellers currently offering the stay and hands her to the seller's own checkout.